At a vineyard software firm, two backend pieces need Claude: a GitHub Actions job that writes changelog summaries, and a plain rented server that answers questions about harvest schedules. Petra wants one rule for choosing credentials.

The rule is a question: does the code have an identity provider, a service that hands the workload a signed token saying what it is? GitHub Actions, AWS, Google Cloud, and Kubernetes all do this. Code in CI, on a server, or in a cluster with such a provider uses Workload Identity Federation, which gives it short-lived tokens for one workspace. An organization admin sets it up in the Claude Console.

The changelog job therefore uses Workload Identity Federation. The rented server's host issues no such token, so it uses a Developer API key, a secret that Petra creates and the server sends with each Claude API request.